# Code review: a credential check script for Claude Platform on AWS

A pull request adds a shell script that validates a Managed Agents vault's MCP OAuth credential through the beta `mcp_oauth_validate` endpoint on Claude Platform on AWS.

```bash
result=$(curl https://aws-external-anthropic.$AWS_REGION.api.aws/v1/vaults/$VAULT_ID/credentials/$CREDENTIAL_ID/mcp_oauth_validate \
    -X POST \
    -H 'anthropic-version: 2026-10-21' \
    -H 'anthropic-beta: managed-agents-2026-04-01' \
    --aws-sigv4 "aws:amz:$AWS_REGION:aws-external-anthropic" \
    --user "$AWS_ACCESS_KEY_ID:$AWS_SECRET_ACCESS_KEY" \
    -H "x-amz-security-token: $AWS_SESSION_TOKEN" \
    -H "anthropic-workspace-id: $ANTHROPIC_AWS_WORKSPACE_ID")

if [ "$(echo "$result" | jq -r '.mcp_probe')" = "null" ]; then
  echo "credential works"
else
  echo "rejected: $(echo "$result" | jq -r '.mcp_probe.http_response.status_code')"
  echo "ask the user to authorize again"
fi
```

**The request is correct.** It uses the regional `aws-external-anthropic` host, signs with `--aws-sigv4` and `--user`, and sends the security token, workspace, version and beta headers.

**A null `mcp_probe` doesn't prove success.** The field describes the probe step that failed. It is `null` when the probe succeeded, and it is also `null` when there was no access token to test. Branch on the top-level `status`.

**`mcp_probe.http_response` can be null.** It holds the MCP server's HTTP error response, and a timeout or a DNS or TLS failure leaves none to capture for the failing step. In that case the script has no status code to print, and "rejected" is the wrong label. Log `mcp_probe.method` as well, since it names the MCP method that failed, for example `initialize` or `tools/list`.

**The `"unknown"` verdict is missing.** That status means the probe couldn't tell whether the credential works, for example after a network error or after a successful refresh whose new access token wasn't tested. The script should validate the credential again in that case.